**Why isn't my plugin's friendly title being used?**

*Hi all, first plugin for Claude Code here! I wrote `"displayName": "Deploy Tools"` in my `plugin.json`, but the team marketplace lists it with its own `displayName`, "Release Helper", and that's the one being used. Did I break something?*

Nothing is broken. A marketplace entry is the record that lists your plugin in a marketplace, and its display fields, `displayName` among them, take priority over the same fields in your `.claude-plugin/plugin.json` manifest. With both set, Claude Code goes with "Release Helper".

Changing the entry's `strict` flag won't help, because that flag concerns whether the entry may add components, and display-field precedence is fixed either way. To get "Deploy Tools", have the marketplace owner update the entry's `displayName`.